The error type `model_request_failed_error` marks failed model requests on a session's stream in Claude Managed Agents (beta, header `managed-agents-2026-04-01`). In a session with async tools, one cause to check is that the workspace doesn't allow the session's inference geography. The error's message doesn't name the geography, and other failed model requests use this type too. If geography is the cause, allow it again and then send a message.